Claude Cowork is Claude's desktop companion for multi-step work. A free course, "Introduction to Claude Cowork", teaches how to use it. A second free product course, "Claude Code in Action", covers a different subject, namely using Claude for development workflows. Both are suggested as product-specific resources for people who have completed the Claude Academy course Claude 101.